A 👎 reaction on a reply from Claude Tag, Claude working in a team's Slack, acts as a mute for the thread that holds the reply. Claude Tag normally keeps answering in threads it has joined without being mentioned, so the reaction ends those unprompted replies in that thread. The mute can be reversed: a mention of Claude that carries a request brings Claude Tag back.